**When Claude Code isn't using a gateway credential**

If Claude Code has no gateway credential in use, an administrator verifying an LLM gateway rollout should confirm that the settings file or variables actually reached the developer machine. Two symptoms identify this state after starting `claude` and sending a message. One is a login screen that isn't the company sign-in screen. The other is the message `Not logged in` combined with no new entry in the gateway log.